A public GitHub repository is the destination for a plugin folder in the final step of submitting to Anthropic's directory. For a plugin made with Create with Claude in claude.ai or the Claude desktop app, you reach this step after exporting the folder from the conversation and checking its manifest and README. Push the folder to the repository, making sure that the repository is public, and then follow the standard process for submitting a plugin.